**Does my backend have to sign the JWT and do the token exchange for workload authorization grants?**

Your code does neither. In Claude Managed Agents, workload authorization grants (WAG, in beta and available by request) need a one-time setup: you add a `wag` credential to a vault and register the issuer URL from the response with the MCP server's authorization server. After that, Anthropic gets an access token whenever an agent needs one. When a session calls the MCP server, Anthropic signs a grant, which is a short-lived JSON Web Token (JWT) identifying the agent and your organization. It sends the grant to the MCP server's authorization server, receives an access token in return, and calls the MCP server with that token.